**Q: I expected Claude's Code Review to complain about our formatting and the tests I skipped, but it said nothing about either. Is it misconfigured?**

That is the expected behavior. Out of the box, Code Review for Claude Code concentrates on correctness, meaning bugs that would break production. Formatting preferences and missing test coverage are outside that default focus. If you want it to look at more, you can widen what it checks by adding guidance files to your repository. Code Review runs on GitHub pull requests for Team and Enterprise plans and isn't available to organizations with zero data retention enabled.